An IT administrator at a credit union has been asked what must be in place before a contractor adds shared browsing between members and support staff to the website. He wants a checklist so the contractor isn't blocked on the first day.

The Cobrowse SDK get-started guide in the Zoom plugin, part of Anthropic's knowledge-work-plugins repository, lists three prerequisites for integrating the Zoom Cobrowse SDK:

1. SDK Universal Credit on the Zoom account.
2. An SDK Key and Secret.
3. A token server for JWT (JSON Web Token) generation.

The key and secret are found in Zoom Workplace under **Advanced** → **Zoom CPaaS** → **Manage**, after clicking **Build App**. The token server is on the list because the guide says to generate JWTs server-side to protect the SDK Secret.